A pottery studio's class-description writer on Cloud Functions is being refused by the Claude API, and its developer keeps adding print statements around the response, hoping a hidden field will explain why. The function signs in with Workload Identity Federation (WIF), exchanging a Google-signed identity token for a Claude API access token.

More logging will not reveal the cause. A failed exchange returns HTTP `401` with the error type `authentication_error` and the message `Authentication failed`, and that response is opaque. The deny reason lives in the Claude Console, on the authentication history page:

`https://platform.claude.com/keys/workload-identity?tab=history`

Open that page and read the reason for the denied attempt. For Google Cloud workloads, the most common Google-side cause is a token lacking the `email` claim, which requesting the token with `format=full` corrects.